`GET /v1/sessions/{id}/events/stream` and `GET /v1/sessions/{sid}/threads/{tid}/stream` are the two stream endpoints of Claude Managed Agents, one at the session level and one for each session thread. Either accepts `event_deltas[]`, the query parameter that enables live previews of assistant text during generation. The thread endpoints are beta-gated and need the managed-agents beta header. On a command line, bare `[]` is a glob pattern, so the URL has to be quoted or written with encoded brackets:

```
/v1/sessions/{id}/events/stream?event_deltas%5B%5D=agent.message
```